**Q: My understanding is that a check from k12-check-for-understanding tops out at three questions. Correct?**

Correct. The cross-cutting checklist in Anthropic's `k12-check-for-understanding` skill requires that the check have 1–3 items and no more. The skill describes a Check for Understanding as small on purpose, a five-minute read of where a class is. Two other checklist entries govern scope and routing. The focus must be confirmed with the teacher first, and every item has to be scoped to that focus. The coherence map, from the coherence-map analysis done while building the check, must ground every prior-grade versus on-grade route, which is the split between a response that points to earlier-grade work and one that points to the current grade's.